# The role of `<Id>` in a Claude Office add-in manifest

The manifest of the Claude Office add-in contains an `<Id>` element holding a UUID. Several debugging techniques in Anthropic's claude-for-msft-365-install plugin depend on that value.

First, it names a sideloaded entry, which is a local manifest installed on one machine for testing. On macOS the sideload script places a file called `<Id>.manifest.xml` in each Office app's `Documents/wef` folder. On Windows it creates a registry value named by the `<Id>` under `HKCU:\SOFTWARE\Microsoft\Office\16.0\Wef\Developer`.

Because the entry carries that name, removal exactly inverts installation. The general form is `clear-addin-cache.{sh,ps1} --id <GUID> --apply`, and the sideload script prints the precise remove command when it finishes. The two kinds of script differ in caution. Sideloading is additive and idempotent, so it installs directly with no dry-run. The `clear-addin-cache` scripts are destructive and dry-run by default.

Precedence also turns on the identifier. When a sideloaded manifest and a centrally deployed one share the same `<Id>`, the sideloaded one wins, according to the plugin's debug command. That makes sideloading a fast way to test a manifest fix before re-uploading it to Admin Center.

Changing the identifier has a tenant-wide effect. Updates to an existing add-in can take up to 72 hours, and when that wait is unacceptable a fresh `<Id>` forces Admin Center and every client to treat the upload as a brand-new add-in. The 24-hour fresh-deploy SLA then applies, and the result is usually much faster. The procedure is to edit `manifest.xml`, replace the text inside `<Id>` with a new UUID (from `uuidgen` on macOS or Linux, or `[guid]::NewGuid()` in PowerShell) and re-upload.